Claude Platform is Anthropic's developer platform for calling Claude models from code. It provides programmatic access to the same models that power claude.ai and Claude Code. Developers build on it in one of two ways. The Messages API offers direct access to the models, and the developer runs the agent loop. Claude Managed Agents is a prebuilt agent harness in which Anthropic runs the loop for the developer.